**Q: While writing our Claude Code plugin policy I keep needing to say where a marketplace comes from. Which settings keys take that information?**

Three Claude Code settings keys accept marketplace `source` values: `extraKnownMarketplaces`, `strictKnownMarketplaces`, and `blockedMarketplaces`. A marketplace is a catalog of plugins that Claude Code fetches from a git repository, a URL, or a local path, and the `source` value identifies that origin.

This example uses `extraKnownMarketplaces`, the key that registers a marketplace on each machine, with a GitHub repository as the source:

```json
{
  "extraKnownMarketplaces": {
    "stable-tools": {
      "source": { "source": "github", "repo": "your-org/stable-tools" },
      "autoUpdate": true
    }
  }
}
```

To install plugins across a fleet, set it in managed settings together with `enabledPlugins`, which names the plugins to install and enable.